Kenya Mitchell, a researcher who reads benchmark fine print, suspected a comparison of AI coding agents might have tuned its attacks against one of the contestants. In the prompt injection evaluation that Anthropic commissioned from Trajectory Labs, which tested Claude Code and Codex versions available as of July 17, 2026, the attacks were optimized against Claude Opus 4.7. That model is not in the reported set, so every model in the evaluation faced the attacks as unseen. Reasoning effort differed by vendor: GPT-5.6 Sol was run on "max" reasoning effort to test it at its highest level of reasoning, while all Claude models were run on high effort.